After turning on caching in a tutoring app that calls the Claude API, a developer wants to announce the speedup in the team's release notes. His reasoning is that caching helped another project he worked on, so it must help here.

The claude-api skill's `/claude-api latency-optimize` workflow, which aims to cut time per completed task, requires two pieces of evidence before any change is called a win. First, the project's eval, its test of answer quality, has to show that quality held. Second, a measurement has to show that the wait fell. Both must come from this workload: the tutoring app's own tasks.

Caching gets no exemption, and neither do streaming or limits, because every workload differs. For the release notes, he should run the tutoring eval with the change in place and time it beside the current setup before claiming anything.